**Using the `anthropic` crate. Can I bucket Claude API failures into 4xx and 5xx without listing every status?**

Add a guard to the `CallError::Api(error)` pattern, which matches every error response. The method `error.is_client_error()` is true for every 4xx, and `error.is_server_error()` is true for every 5xx, such as 500, 504 and 529:

```rust
match err {
    CallError::Api(error) if error.is_client_error() => { /* 4xx */ }
    CallError::Api(error) if error.is_server_error() => { /* 5xx */ }
    _ => { /* timeouts, connection failures, anything else */ }
}
```

To single out one status, compare `error.kind()` with an `ApiErrorKind` variant, such as `ApiErrorKind::RateLimit` for 429, and place that arm above the range arms because the first match wins. When a status has no `ApiErrorKind` variant, the Rust SDK lets you compare `error.status()` directly.